**The one time a loop delays its answer to a tool call**

Most tool calls in an async tool loop on the Claude Messages API are answered right away. The exception needs two conditions together: the response calls nothing except `wait`, and a background call is still running. The loop then stays silent until one of two events, a finished call or the time limit. Its next message carries the answer to `wait` plus any late results, the final outcomes of finished background calls. If nothing is running, there is no delay. This deliberate pause is called holding the wait call.